**Which token a bot needs for an external Zoom meeting**

Feb 2026 is the dividing line for bots that join external Zoom meetings, according to the meeting-bots guide in the partner-built Zoom plugin for Claude. Before that date the JWT used for Meeting SDK authentication is enough on its own. After it, the JWT must be paired with an OBF token, written as `param.onBehalfToken = obfToken;` in the join parameters. For your own meetings the guide lists no date condition, and the JWT is paired with a ZAK token through `param.userZAK = zakToken;`.